Draft the X, escalate, get more facts, watch and wait, something else: these five default branches seed the decision tree that closes a Data Processing Agreement review. They are not binding, and Claude is expected to adapt them to the results of the particular review, using the format under `## Outputs` in CLAUDE.md. The tree is the output and the lawyer picks the path. This closing step is specified by `dpa-review`, a privacy-legal skill in Anthropic's claude-for-legal repository.